A log line is enough to diagnose a scope mismatch on the Claude Compliance API, because the 403 body prints the key's scopes beside the ones the endpoint accepts. No visit to the Claude Console or claude.ai is required. Consider this message:

```text
Missing required scopes. Got: ['read:compliance_user_data'] Needed one of: ['read:compliance_activities', 'read:org_audit']
```

Here the key holds only `read:compliance_user_data`, while the call wanted `read:compliance_activities` or `read:org_audit`. The label that marks what the key holds is `Got:`.